**"This account is not approved by your enterprise admin"**

"This account is not approved by your enterprise admin" is a Claude Desktop message that members can report on a managed computer, such as one prepared for Cowork (local mode) under a Claude Enterprise organization's HIPAA configuration. It means that the member signed in with an account that isn't in the organization named by `forceLoginOrgUUID`, a key in the Claude Desktop policy that administrators deploy.